A platform engineer already runs a caching proxy that speeds up downloads for her team, and she wants the commands Claude Code runs in isolation to send their traffic through it.

Claude Code's sandbox isolates Bash commands from the filesystem and network on macOS, Linux and WSL2, and it can hand traffic to a proxy you run yourself. `sandbox.network.httpProxyPort` routes sandbox HTTP traffic through your own proxy, and `sandbox.network.socksProxyPort` does the same for SOCKS traffic. She can set either one in any settings file: user, project (`.claude/settings.json`), local (`.claude/settings.local.json`) or managed.

A related key does a different job. `sandbox.network.tlsTerminate` has the sandbox proxy terminate TLS so that it can read HTTPS requests. Its scope is narrower: only user settings (`~/.claude/settings.json`) or managed settings, and not project or local files.